**Q: We verify agent memory when it's written and keep the hash in the same record. That covers integrity, doesn't it?**

Not by the standard in Anthropic's Zero Trust for AI Agents guide, which differs from your setup on both points. It recommends integrity validation "at every retrieval, not just at storage time", and it says to store hashes in tamper-resistant logs separate from the memory content itself. The guide also advises tagging each memory element with its source and the conditions under which it was added. When validation fails, the recommended response is to reject the suspect context and alert security teams, instead of allowing potentially poisoned memories to proceed.